Taking a key's creator out of Claude Platform does not always cut off the key. Suppose an engineer sets up credentials for a nightly batch script and later leaves, and the script still reaches the Claude API the next morning. That is the behavior of a service account key. To end that key's access to a workspace, remove the service account itself from the workspace; the key stops working there shortly after that change.